The `thinking` parameter of the Claude API cannot switch thinking off on Claude Opus 5.6, Claude Sonnet 5.6 or Claude Opus 5.5, where thinking is always on. Omitting the parameter and sending `{"type": "adaptive"}` are equivalent. Sending `{"type": "disabled"}` returns a 400 at every effort level, and a thinking budget returns a 400 too. This Python request thinks even though it has no `thinking` argument:

```python
response = client.messages.create(
    model="claude-opus-5-6",
    max_tokens=16000,
    messages=[{"role": "user", "content": "What is 27 * 453?"}]
)
```